Copying a file's text into a request by hand is unnecessary when the Claude API is called through `ant`, the Anthropic CLI. The CLI can read the file and inline its contents, both within a body that arrives on stdin and within structured flag values. To ask for this, write an at sign followed by the file's path, the form known as `@path`.